Cloud sandboxes in Claude Managed Agents (beta) are the isolated Linux containers that sessions receive when they reference a `type: cloud` environment. Each one comes with common language runtimes, databases and command-line tools preinstalled. An environment's `packages` field is a separate mechanism, which installs packages into the sandbox before the agent uses it.